The Chatbase MCP server, the official connector between Claude and the Chatbase customer support platform, leaves access control to the user. Permissions are chosen per resource rather than granted all at once. Read-only access is supported, for a user who wants Claude to look at a workspace without changing it. Two abilities, delete and export, are off by default.